When external SHAs in a plugin marketplace have gone stale, the CI actions of anthropics/claude-plugins-community have a maintenance loop for the problem. The loop finds the stale SHAs, performs validation inline at the new HEAD, and then opens a single pull request. It runs with the `contents: write` and `pull-requests: write` permissions and without any secret. The composite action that does this is `bump-plugin-shas`, kept under `.github/actions` in a GitHub repository whose README declares it deprecated.